**Quarter-end valuation review, not deal-time underwriting**

Reviewing the valuation of a fund's portfolio at quarter end is a different task from underwriting a deal at the time it is being made. For the quarter-end task, valuation packages from the general partner (GP) are ingested, passed through the valuation template, and followed by staged reporting for the limited partners (LPs). The component built for this is `valuation-reviewer`, part of the Valuation Reviewer plugin in the Claude marketplace on claude.com. Deal-time underwriting is explicitly outside what it should be used for.